An exporter should not assume that a chat attachment always comes back in the format the user uploaded. Some Word, PowerPoint and PDF files attached in claude.ai are stored as extracted text, and for those the original upload cannot be retrieved through Anthropic's Compliance API. What the integration receives in that case is the extracted text, served by the file content endpoint.